Mei switches between several models in Claude Code during a week of refactoring. Whenever she tries one she hasn't used before, she adjusts how hard it works, and she would rather have her preferred starting point apply automatically. The setting `effortLevel` does that: it sets a default effort level for models without a saved level of their own.

The condition matters. The default is for models with no saved level, so a model that already has its own saved level isn't covered by it. Mei adds `effortLevel` to `~/.claude/settings.json`, though any settings file accepts it, including `.claude/settings.json`, `.claude/settings.local.json`, and managed settings. A ceiling is a different job, handled by `maxEffortLevel`, which caps the effort level for every model or per model.